Sketching a data model on a whiteboard, a developer at a car rental company draws one box called "external access." It holds both the logins Claude uses for internal services and the list of sites Claude may or may not reach from Slack.

The Claude Tag API treats these as two things, so the box should be split. The API is a beta for Claude Enterprise organizations that manages Claude Tag, Claude acting as a teammate in Slack. Service credentials and allowed or blocked domains are both parts of a Bundle, a named set of access to tools that attaches to a channel or workspace.

Credentials have their own endpoints, come in types, and have limits. Domains have separate endpoints, are described with match fields, and have limits too. Her code needs one path for each, checked against that resource's fields and rules.